# Which Update Workspace URL and credential to use

Update Workspace (`POST /v1/organizations/workspaces/{workspace_id}`) edits a Claude workspace's settings. Anthropic shows the call for three platforms, and the platform you work on decides where the request goes and how it authenticates.

**On the Claude API directly,** call `https://api.anthropic.com/v1/organizations/workspaces/$WORKSPACE_ID` and send `Authorization: Bearer $ANTHROPIC_API_KEY`.

**On Claude Platform on AWS,** the address carries your AWS Region in its hostname, and the request is signed with AWS SigV4:

```
https://aws-external-anthropic.$AWS_REGION.api.aws/v1/organizations/workspaces/$WORKSPACE_ID
```

**On Google Cloud (Anthropic managed),** the hostname is fixed, and the project and the `global` location are in the path. The standard workspace path comes last, after `claudeOrganization/invoke`:

```
https://claude.googleapis.com/v1/projects/$ANTHROPIC_GOOGLE_CLOUD_PROJECT/locations/global/claudeOrganization/invoke/v1/organizations/workspaces/$WORKSPACE_ID
```

The credential there is an application-default access token from the `gcloud` command-line tool, sent as a Bearer token:

```bash
-H "Authorization: Bearer $(gcloud auth application-default print-access-token)"
```

| Platform | Host | Authentication | Extra header |
|---|---|---|---|
| Claude API | `api.anthropic.com` | Bearer API key | none |
| Claude Platform on AWS | `aws-external-anthropic.$AWS_REGION.api.aws` | SigV4 | `anthropic-workspace-id` |
| Google Cloud (Anthropic managed) | `claude.googleapis.com` | Bearer `gcloud` token | none |

The remaining parts of the request need no decision. All three examples send `Content-Type: application/json` and `anthropic-version: 2026-10-21`, and all three post one JSON body made of `display_color`, `external_key_id`, `name`, `tags` and `user_profile_id`. A value inside that body can still depend on the platform: on Claude Platform on AWS, `external_key_id` for an AWS KMS key is that key's ARN.